For live-avatar resources held in a Runway Dev account, a coding agent can retrieve, list, update and delete avatars with `get_avatar`, `list_avatars`, `update_avatar` and `delete_avatar`. Avatar knowledge documents have a set of their own that adds a create operation:

- `create_avatar_knowledge_document`
- `get_avatar_knowledge_document`
- `list_avatar_knowledge_documents`
- `update_avatar_knowledge_document`
- `delete_avatar_knowledge_document`

These nine tools are part of the Runway Dev plugin in the Claude marketplace.